The cash figure on the balance sheet is fed by the bottom of the cash flow statement. That Ending Cash equals Beginning Cash plus the period's Net Change in Cash, and the net change is `CFO + CFI + CFF`, meaning operating, investing and financing cash flows added together. This link between the two statements is specified in `references/formulas.md`, the formula reference of the 3-statement-model skill in the model-builder plugin of Anthropic's anthropics/financial-services repository.